**The nested `error` object in a Managed Agents failure**

`error` is the object inside a Claude Managed Agents (beta) failure response that describes the problem. It has its own `type` and a human-readable `message`. Two fields sit beside it at the top level of the JSON body: `type`, whose value is `"error"`, and `request_id`. The body arrives together with an HTTP status code. This layout is the standard Anthropic API error format, and Managed Agents did not define one of its own.

```json
{
  "type": "error",
  "error": {
    "type": "invalid_request_error",
    "message": "Description of what went wrong"
  },
  "request_id": "req_011CRv1W3XQ8XpFikNYG7RnE"
}
```